A figure that appears on several slides of a pitch deck has to be identical each time. Other faults to look for in each slide image are large colored placeholder boxes with data dumped in, content running past the slide boundary, mismatched font sizes among same-level boxes, and inconsistent bullets within a section. Charts and tables should fill their designated areas, text should be readable against its background, and tables should be real objects, not columns faked with `|` or tabs. Together these checks form the Phase 4 validation checklist in the pitch-deck skill of Anthropic's anthropics/financial-services repository.